The ingress rule for calling a Google API lets a Claude Tag Google Cloud identity connection reach a resource inside a VPC Service Controls perimeter. It covers the API that Claude calls, such as `storage.googleapis.com`, in the project that holds the resource. The identity to allow is the service account, or the federated identity if the connection doesn't name a service account. IAM roles still decide what the identity can read or change, and the rule admits it from any network.